# Step by Step: Anthropic's Outside Business Activity Request Form

An Anthropic employee who wants to consult or join a nonprofit board goes through conflict-of-interest (COI) review. According to Anthropic's guide "How Anthropic's Legal team uses Claude," the Outside Business Activity Request Form expedites that review. The company's employment lawyers were previously spending significant time on routine COI form reviews, and the workflow takes the routine cases off their plate.

A request moves through these steps:

1. **The employee fills out the form.** It collects the employee's department, manager, and a description of the proposed activity.
2. **Claude reads and analyzes the submission.** The analysis is made against the COI policy framework.
3. **Claude asks for more information if needed.** Under the earlier process, reviewers followed up with employees over multiple rounds to surface details.
4. **Claude proposes an outcome.** The recommendation is sent to lawyers via Slack.
5. **Lawyers handle approval.** The recommendation lands in the legal team's queue with the analysis already completed.

Consider an employee who has been invited onto a nonprofit board. That person enters a department, names a manager, and describes the board role. If the description leaves something out, Claude requests the missing information before proposing an outcome. What reaches the lawyers in Slack is a recommendation awaiting their approval.